Claude Duet gained a choice of model and effort level, according to an entry in Anthropic's Claude changelog dated December 21, 2026. The entry said that users can now pick both settings on the Pro, Max, and Ultra plans. On Team plans the option is conditional: it is available when the organization's settings allow it.